A webhook subscriber and a session stream reader in Claude Managed Agents (beta) cannot assume they will see identical type strings, because webhooks have a separate list of event types in which some names differ. For an idle session, the webhook says `session.status_idled` and the stream says `session.status_idle`. Persisted events such as `user.message` put the domain before the dot and the action after it. That convention is written `{domain}.{action}`, and the stream-only event deltas do not follow it.